**Saving only the text of a reply loses part of the turn**

A chat backend might extract the text blocks from a Claude Fable 5.1 response and store just those for the next request. That alters the assistant turn, which should go back to the Claude API unmodified, with its thinking blocks. In Python, the full content is kept like this:

```python
messages.append({"role": "assistant", "content": response.content})
```

Later requests then add new turns after the last one and never rewrite what came before. This discipline is called keeping the conversation history append-only.